**Q: What kinds of instrument files can the instrument-data-to-allotrope skill actually convert, and how does it read them?**

The skill, part of the Bio-Research plugin in Anthropic's knowledge-work-plugins GitHub repository, states that it can convert any instrument data that maps to an Allotrope schema. It parses in three tiers. Native parsers from the allotropy library give the highest fidelity and are validated against vendor-specific formats. A flexible fallback parser handles any tabular data (CSV, Excel, TXT) by mapping its columns to ASM fields, ASM being the Allotrope format that the skill converts to. The third tier is PDF extraction, which pulls tables out of a PDF and then applies the same flexible parsing to them.